**Update a Memory (Amazon Bedrock beta API)**

Update a Memory is the Memories (Amazon Bedrock) beta API operation for changing a memory in a memory store. The HTTP method for the update is POST. Its path identifies both the store, through `{memory_store_id}`, and the memory being updated, through `{memory_id}`.

```
POST /anthropic/v1/memory_stores/{memory_store_id}/memories/{memory_id}
```